**This is the third time I've raised the same group's cap in Claude Enterprise. Are they overspending?**

Possibly, but there is a second explanation. Repeated raises on one group's spend cap can mean its usage is growing, or they can mean the cap was set below what those members actually need. A cap that is too low blocks real work without reducing the underlying spend. Your review should determine which of the two is happening, because the remedies differ. When usage is the symptom, adjust the settings that move spend, such as the default model or the effort level. When the cap itself is the problem, re-base it to match what the group needs.